**Troubleshooting: skill, plugin and connector numbers shifted in the Claude Enterprise Analytics API**

The symptoms below trace to the change, announced on November 20, 2026, in how chats in Chat and Cowork unified count as sessions.

**A plugin named `third-party` appears in Get Plugin Usage.** In chats that the change reached, the API does not receive the names of some skills and plugins that Anthropic did not make, such as the ones your organization built. Those plugins can be reported with the `plugin_name` value `third-party`.

**Spend for a custom skill fell.** The missing names also affect Get Skill Usage, where spend for these skills can omit the affected chats. `estimated_overage_spend` can be lower, and `attributed_list_price` can be lower or `null`. In List User Activity, `distinct_skills_used_count` can leave these skills out, so its total across the `chat` and `sessions` objects of `chat_cowork_unified_metrics` can drop.

**Skill use shows in `sessions` on a day with no session.** This is expected, since skill and plugin use counts in `sessions` regardless. Tool actions and file edits count there during the session, so `action_count` and `file_edit_count` can rise or fall. Artifact counts can move between the two objects.

**Connector user counts dipped.** In Get Connector Usage, `individual_auth_distinct_user_count` and `managed_auth_distinct_user_count` left out some users of affected chats. A fix announced on November 23, 2026 restores most of those users for most organizations, in data for November 19, 2026 (UTC) and later. Pull those days again. Other counts from the connector, skill, and plugin usage endpoints can be higher or lower.

**You want to isolate the affected chats.** The API does not reveal which rule a chat follows. The rollout is gradual, existing chats can change after new ones, a chat stays on the previous rule until it is reached, and past activity is not recounted.